**I keep seeing "ScriptSense" mentioned alongside Jumpcut. What does it actually give you when you use it?**

ScriptSense is the product Jumpcut built, powered by Claude, to cut down the hours an entertainment team spends analyzing each screenplay. A team uploads its scripts, and ScriptSense returns comprehensive script coverage, meaning a written analysis of the screenplay, in seconds. Anthropic's case study on Jumpcut lists scene summaries, character breakdowns and similar titles among the things that coverage spans. The aim the founders had in mind was to let teams seriously consider a more diverse range of projects.